**Q: Can I create an IdP group that makes someone the Primary Owner of our Claude organization through SCIM?**

No, SCIM group mappings can't assign the Primary Owner role. Group mappings link groups in your Identity Provider (IdP) to roles such as Owner, Admin or User, but Primary Owner is outside that mechanism. The only way to move it to another person is a manual transfer from Organization settings > Members in Claude. If the current Primary Owner isn't the person you intend to hold the role, make that transfer first, so the intended Primary Owner is in place before you enable SCIM.